For some remote MCP servers in Claude for Excel, PowerPoint, Word and Outlook on third-party platforms, there is no `discover` field to switch OAuth sign-in on or off. A sign-in is always offered if such a server has no headers. If it has headers but no OAuth setting, the add-in connects to it immediately on loading. These rules apply to servers supplied through the Enterprise Admin Console, as opposed to those written in the `mcp_servers` key.